When a token figure for a Claude prompt needs checking, look at where it came from. A number returned by the Claude API at `POST /v1/messages/count_tokens`, using the model ID intended for inference, is accurate. Any estimate is wrong for Claude if it was produced by `gpt-tokenizer`, by OpenAI's `tiktoken`, or by a similar tokenizer.